Mei, a product manager, is writing requirements for three tools: an app that shows patients their own data, a clinician tool that edits visits, and a nightly background job. She wants to write down what access each one requests. The SMART on FHIR reference in the fhir-developer skill of Anthropic's Claude for Healthcare plugin gives examples in SMART v2 scope syntax, where a scope is a string naming a context, a resource and permissions.

For the patient app, `patient/Observation.rs` grants read and search on Observations for the current patient, and `patient/*.rs` widens that to all resources for the current patient. For the clinician tool, `user/Encounter.cruds` grants full CRUD (create, read, update, delete) plus search on Encounters the user can access. For the job, `system/*.rs` lets a backend service read and search all resources.